**Can an agent in Claude Managed Agents on Amazon Bedrock look at an image I've already stored with the Files API?**

Not by reference. A `file_id` is the identifier that the Files API returns so you can upload once and reuse a file, and it is one of three image source types, alongside URLs and base64 data. Managed Agents on Amazon Bedrock accepts only the last of these. Vision itself is available there for all Claude models, so your choice of model isn't the obstacle; the source type is. Encode the image as base64 and send the data itself. The same applies if your image lives at a web address: download it in your own code, encode it, and pass the encoded result.